**`BetaGoogleManagedRetiredKey`**

`BetaGoogleManagedRetiredKey` is the object that describes an encryption key a region has retired. It belongs to the beta Google-managed data controls of the Claude API, which manage a user profile's keys and buckets for Claude on Google Cloud's Agent Platform. The customer must keep a retired key usable until its `expires_at` time.